When a Workspace has Human Review switched off and batch creation is unavailable in it, an attempt to create a Message Batch (many Messages API requests sent together) through the Claude API's `POST /v1/messages/batches` is rejected. Sending the request through a Workspace where Human Review is on resolves the problem. The rejection is recognizable by HTTP status 400 and a response body whose `error.details.error_code` reads `workspace_human_review_disabled`.